**The Cowork task deletion check in Claude Desktop**

The deletion check is how Claude Desktop finds Cowork (local mode) tasks that have been inactive for longer than the `cleanupPeriodDays` setting. Under the HIPAA configuration on Claude Enterprise plans, the check runs after the app starts and every six hours while it stays open. All of these conditions must hold:

- Claude Desktop is open.
- The member who owns the tasks is signed in.
- That member is switched to the organization.
- The computer is online.
- Claude Desktop can read `cleanupPeriodDays`.